# Troubleshooting: asking a Claude Enterprise control to do the wrong job

**Symptom: the retention window is short, yet older records still appear through the Compliance API.**
This is expected. The custom window, which deletes conversation content on the organization's schedule, limits what members keep. The Compliance API, the record of activity feed events, chat data and file content, follows a separate model. Activity feed events and transcripts of remote sessions, meaning those run on Anthropic's servers, stay for six years whatever window is set. Local session transcripts from Cowork and Claude Code differ: they follow a finite custom window, or six years when there is none.

**Symptom: a short window is being proposed to keep certain content away from Claude.**
Retention governs content only after the fact. Inference hooks act first. Every prompt from Claude chat, Cowork and Claude Code goes to a server that the security team or their vendor operates, and that server returns an allow-or-deny decision before Claude answers. Content that should not reach Claude at all is blocked there.

**Symptom: someone wants retention to wall off one part of the company's data.**
The setting is organization-wide and cannot do this. Full separation is a question of whether to create a separate organization, so move the discussion to that decision.

**Symptom: audit logs were pulled, but they show no conversation text.**
Audit logs record who did what and when, covering admin and member actions, and contain no prompts or completions. The Compliance API carries audit log events alongside the conversation record, so both can come from one place. A request for what was said needs the content, and metadata alone does not answer it.